**Claude Fable 5.1 agent, lots of tool calls, target is Microsoft Foundry. Interleaved thinking there or not?**

That turns on who hosts it. On Microsoft Foundry (hosted on Anthropic), interleaved thinking, meaning reasoning between tool calls, is Available through the Messages API for Claude Fable 5.1. The same holds for Claude Fable 5.2 and Claude Fable 5, and for Claude Mythos 5.2, Claude Mythos 5.1 and Claude Mythos 5. Claude Models on Google Cloud (Google managed) lists those six models too.

Microsoft Foundry (hosted on Azure) is different: its interleaved thinking list contains no Claude Fable model and no Claude Mythos model. For a Claude Fable 5.1 agent on Foundry, the Anthropic-hosted option is the one with listed support.